Context integrity validation is the practice, described in Anthropic's "Zero Trust for AI Agents" guide, of checking an agent's persisted context before the agent uses it. It rests on two mechanisms. Cryptographic hashes detect unauthorized modification of stored content, and source attribution records where each memory element originated. The guide says that, used together, they let an organization identify tampering and quarantine memories that were derived from untrusted sources.